**Q: Anonymous webhook subscriptions on an MCP server: allowed?**

Not under SEP-3415, the MCP Events Extension (created 2026-10-05, Final). Webhook delivery requires an authenticated principal, and events are authorized with the same MCP principal as tools.

The reason lies in how subscriptions are identified. A webhook subscription's identity is the tuple `(principal, delivery.url, name, arguments)`: the subscriber, the callback URL, the event type's name and the subscription arguments. An authenticated principal in that tuple keeps other tenants from guessing it. Without authentication, anyone could unsubscribe another tenant or rotate the secret that signs that tenant's deliveries. The server-derived `id` doesn't fill this role, because it is a routing handle and not a capability.